A real estate listing assistant is starting simple, but its developers may later want Claude to run code. They would like a model on Azure that lets them change where inference runs without changing models.

Claude in Microsoft Foundry has two hosting options, hosted on Azure and hosted on Anthropic, and eight models come in both. By default deployment name, they are Claude Opus 5.5 (`claude-opus-5-5`), Claude Opus 5 (`claude-opus-5`), Claude Opus 4.8 (`claude-opus-4-8`), Claude Sonnet 5.6 (`claude-sonnet-5-6`), Claude Sonnet 5.5 (`claude-sonnet-5-5`), Claude Sonnet 5 (`claude-sonnet-5`), Claude Haiku 5.5 (`claude-haiku-5-5`), and Claude Haiku 4.5 (`claude-haiku-4-5`).

The team could begin with Claude Sonnet 5.6 hosted on Azure, the option recommended for most workloads. When code execution is needed, which Azure hosting lacks, they create a deployment of the same model hosted on Anthropic and put its name in `model`.